**Q: Why does Claude's takedown skill put so many checks around what looks like a quick form?**

The `/ip-legal:takedown` skill in Anthropic's anthropics/claude-for-legal repository gives its reasoning directly: the DMCA §512 notice-and-takedown system is "fast, cheap, and consequential in equal measure." By its account, a takedown is a sworn statement under penalty of perjury that gets content pulled with no judicial review. A counter-notice is another sworn statement, one that consents to federal jurisdiction and puts the content back. Both decisions can become litigation. The skill says it handles all three moves, which are sending a notice, triaging a received one and drafting a counter-notice, with the guardrails each warrants.